**Q: Legacy ZDR plus Claude Opus 5.6: what are the gotchas on scope?**

There are three, and they start from the fact that Claude Opus 5.6 is a Covered Model, which requires 30-day retention unless you qualify to use it with zero data retention.

First, a Legacy ZDR (legacy zero data retention) arrangement isn't automatic eligibility, because not every organization that has one can use Claude Opus 5.6 under it. Second, eligibility you've been granted might not extend to requests made under the Cyber Verification Program, which has its own rules for Legacy ZDR. Third, these eligibility rules don't apply to requests that use Enterprise Frontier Safeguards (EFS) or to apps that use App Attest.